A product manager at a ticketing company, Malik, is about to sit down with Claude to plan a seat-reservation feature. He is not an engineer, and he wants to know what information to bring so that the first conversation is useful.

The system-design skill in Anthropic's Engineering plugin begins its five-step framework with Requirements Gathering, which covers three kinds of input. Functional requirements describe what the system does. Non-functional requirements cover scale, latency, availability and cost. Constraints cover team size, timeline and the existing tech stack.

Malik can sort his notes the same way. Holding a seat while a customer pays is functional. The number of buyers during a big sale, acceptable response time, tolerable downtime and the budget are non-functional. His three engineers, his launch date and the technology that the company already runs are constraints.